**Check before rerunning a failed create command**

Treating every nonzero exit as "nothing happened" is unsafe in a script that creates Claude API sessions (beta) with the `ant` CLI. One failure occurs only after the request went out, so the session exists even though the command returned exit code 1.

```bash
ant beta:sessions create \
  --agent '{type: agent, id: agent_011CYm1BLqPXpQRk5khsSXrs, version: 1}' \
  --environment-id env_01595EKxaaTTGwwY3kyXdtbs \
  --transform no_such_field
```

The cause is a `--transform` expression that matched nothing in the response body, and commands that change a resource behave the same way.